**Q: Worked example, please. My display is 2560×1600, I return 1280×800 screenshots, and Claude clicks `[400, 250]` right after a zoom. Where do I click?**

At `[800, 500]` on the real display. In Claude's computer use toolset (`computer_toolset_20260801`), coordinates are measured in pixels of the full-display screenshots you return, starting from the top-left corner. You halved the screenshots, so you double the values before applying them.

The preceding `zoom` has no effect on that math, because Claude never gives coordinates relative to a zoomed image. The same pixel space covers `coordinate`, `start_coordinate` and `region`. It also covers what `cursor_position` reports: with the real cursor at `[800, 500]`, you would report 400 and 250.